**Annotated terminal session: a namespace that was used before**

An engineer preparing a Claude Enterprise MCP tunnel Helm install starts with the dedicated namespace:

```bash
kubectl create namespace mcp-tunnel
```

`kubectl` responds with an `AlreadyExists` error, and there are two possible histories behind it.

*A tunnel stack still runs there.* It must be left alone, since reusing its name can replace the running stack. The new install takes a different name that contains `mcp-tunnel`, and its `values.yaml` goes in a new directory so that the existing install's files survive.

*The namespace belonged to a removed install.* The engineer inspects it:

```bash
kubectl -n mcp-tunnel get secrets
```

The error could be ignored if nothing from the removed install were listed. In this session an old Secret shows up. That rules out the namespace, because the setup component keeps a certificate authority (CA) that it finds there. The engineer picks `mcp-tunnel-2` and stores the connect token under it, pasting the token at the prompt:

```bash
kubectl create namespace mcp-tunnel-2
(
  printf 'Connect token: '; read -rs TOKEN; echo
  [ -n "$TOKEN" ] && printf %s "$TOKEN" |
    kubectl -n mcp-tunnel-2 create secret generic tunnel-connect \
      --from-file=connect-token=/dev/stdin
)
```

The line `secret/tunnel-connect created` confirms it. Had the engineer already run this step in the old namespace, the `tunnel-connect` Secret created there would need deleting.

From here on, `mcp-tunnel-2` replaces `mcp-tunnel` in every step and command for this install only, namespace included. A different name is also used when you want another release name, or, with Argo CD, when an Application or an earlier install's namespace has the name already, unless you are reusing your files after a compromise.